# Developer diary: an afternoon in WSL with Claude Managed Agents

**13:10.** The goal today is a first agent on Claude Managed Agents, which is in beta, using the Claude API. My laptop runs Windows, so I opened Windows Subsystem for Linux (WSL) and installed the `ant` CLI there:

```bash
curl -fsSL https://platform.claude.com/install/ant.sh | sh
```

**13:20.** I already had a Claude Console account from https://platform.claude.com/, which the CLI route needs. With the CLI installed, the remaining step was the sign-in:

```bash
ant auth login
```

A browser opened. As this was my first sign-in and I belong to two organizations, I chose one of them and then a workspace. Someone in a single organization would go straight to the workspace.

**13:35.** Note to self: the sign-in happened inside WSL, so my scripts must run inside WSL as well in order to find it. I moved the project folder over.

**13:50.** There are two ways forward. Claude Code can set up the agent for me with one command:

```text
/claude-api managed-agents-onboard
```

The manual path has four stages in order: create an agent, set up an environment, start a session, stream the agent's responses. I chose the manual path to learn the parts.

**14:15.** The word "session" confused me until I pinned it down. It is one running instance of an agent inside an environment, busy with a specific task and producing outputs. My application and the agent communicate by exchanging events. The request I send is a user turn, and tool results and status updates are events as well.